"Search flights, plan trips, and manage bookings" is the tagline of an airline app offered in the Claude marketplace on claude.com. Those three activities summarize the Turkish Airlines listing, which identifies itself as the carrier's official MCP App. To start using it, a visitor to the listing page selects the button labeled "Add to Claude."